`with_options()`, like `copy()`, swaps credentials in the Python `anthropic` SDK v2 for the Claude API. Whatever credential is passed takes the place of the client's own, and the two need not be of the same kind. Settings supplied by the old credential's config or profile, namely a base URL and headers, leave with it, and those of the new credential apply. A base URL that the code passed itself is kept.

```python
client = Anthropic(api_key=key)
token_client = client.with_options(auth_token=token)  # holds only the token
```